**Decision guide: which agent activity type answers the question?**

The Claude API compliance activity feed, `GET /v1/compliance/activities`, records events for agent deployments and agent sessions on the API platform under separate activity types. Start from the question, then pass the matching type to the `activity_types[]` filter.

**Was a deployment run on demand?** Use `platform_agent_deployment_run_triggered`. The returned object is `PlatformAgentDeploymentRunTriggered`, and its `deployment_id` tells you which deployment was run.

**Was a deployment archived, or was it deleted?** The feed keeps these apart. Choose `platform_agent_deployment_archived` for archiving and `platform_agent_deployment_deleted` for deletion from the API platform. Request both types to see both actions.

**Was a session created, archived or deleted?** Session events include `platform_agent_session_created`, `platform_agent_session_archived` and `platform_agent_session_deleted`. Each one identifies its session with a required `session_id` string, written like "session_01HX...".

**Was something removed from a session, rather than the session itself?** Pick `platform_agent_session_resource_deleted`. The name is close to `platform_agent_session_deleted`, but this type records the removal of a resource that was attached to a session. It supplies the removed resource's `resource_id` along with the `session_id` of the session it belonged to.

**Which identifier should a report group by?** Deployment activities group by `deployment_id` and session activities group by `session_id`, since each is required on its own family of events. Grouping by `workspace_id` takes more care, because on both deployment and session activities that field is optional and its value can be null.